Halfway through filling in a company forecast, a startup's finance lead sees error codes across several tabs and is tempted to delete the offending rows. The 3-statement-model skill in the model-builder plugin of Anthropic's anthropics/financial-services repository addresses both the errors and the impulse. When pre-built formulas reference cells that haven't been populated yet, temporary #REF! and #DIV/0! errors are to be expected until all inputs are complete. When formulas produce unexpected results, the skill has Claude trace precedents, following the cells that a formula draws on, to identify missing or incorrect inputs. As for deletion, the skill warns never to delete rows or columns without first checking for formula dependencies across all tabs. The finance lead's errors may simply reflect inputs that are still blank.